**Pulling the plug on a batch with a wrong prompt**

Ten minutes after submitting a large job to Claude's Message Batches API, a developer spots a mistake in the prompt and cancels the batch. What about the requests that had not yet been sent to the model? They are not billed. When the batch's results become available, each of those requests has its own entry, and the result type recorded for it is `canceled`.